An online furniture store already routes tickets through a traditional machine learning classifier, and several scripts call it. The developer wants Claude to take over the classification. When such an automation exists, the function that wraps the Claude API call should copy its signature, meaning the same inputs and outputs.

A team with nothing in place can use this default shape: one string in (the ticket text), and two values out (a one-sentence summary and the intent label). In Python the signature and a call look like this:

```python
def classify_support_request(ticket_contents):
    ...  # call Claude, then parse the response
    return summary, intent

summary, intent = classify_support_request("Where is my sofa?")
```

The equivalent name is `classifySupportRequest()` in TypeScript, Go, Java and PHP, and `ClassifySupportRequest()` in C#. The argument is `ticketContents` in TypeScript, C#, Go and Java, and `$ticketContents` in PHP.